The `timeout` setting of the Anthropic TypeScript SDK is a per-attempt limit whose reach varies by request type.

* For a streaming request, it applies only while the SDK waits for the response headers. A stream that has started is never ended by it.
* For a file download, it likewise covers just the wait for the headers.
* For a non-streaming request, it spans the full time that Claude takes to respond, because the Claude API sends headers only when the response is complete. Reading the response body counts as well.